**Per-user cap for a developer on two teams in Claude apps gateway**

A per-user cap is a Claude apps gateway spend limit set for one specific developer. It is the remedy for developers who can bill two teams, because by default such a developer gets the lowest of their groups' caps across all sessions. Setting a per-user cap keeps the lower limit of one team from halting the work that the developer does for the other team.